**The runner's startup snapshot of `~/.claude/`**

The Claude Code self-hosted runner takes a snapshot of its host's `~/.claude/` directory a single time, at startup. For end-to-end testing, this sets the order of work: install the capture Stop hook, which writes each turn's final reply to a file, and only then start the runner. A hook added while the runner is running takes effect only after a restart. Self-hosted environments are in public beta on Team and Enterprise plans.